**Managing how users work on remote hosts from Claude Desktop**

An organization may want its Claude Desktop users to pick from prepared server connections, to run Code sessions on a host instead of on their own devices, or to be limited in which files they can download from that host. All three are administrator options that belong to SSH remote sessions, the Claude Desktop feature for running Code sessions on a host over SSH. These options come after the first step, which is turning SSH remote sessions on.